# Acceptance tests for a client of self-hosted Claude Managed Agents 0.20.0

A client built against 0.16.0 or earlier should pass these five tests before its server is upgraded to 0.20.0. Tests 2 and 5 also matter for clients built against 0.17.0.

**Test 1: an idle stream.** Open an event stream and let 10 minutes pass without an event. Releases after 0.16.0 close the stream at that point without sending an error, although the turn might still be running. The client passes if it reconnects and lists past events to recover anything it missed.

**Test 2: an expired token.** Let the single sign-on token expire in the middle of a turn. Releases after 0.17.0 close the stream 1 minute later, again with no error, and the turn continues. The client passes if it obtains a fresh token, reconnects, and fills the gap from past events.

**Test 3: memory store permissions.** Inspect the `access` value that the client sends for a memory store. It must be `read_only` or `read_write`. The numeric values swapped meanings after 0.16.0, so a number yields the other permission and no error reveals it.

**Test 4: task submission.** Confirm that the task is sent in a `user.message`. Outcomes aren't available after 0.16.0, and `user.define_outcome` returns a `400` error. Separately, confirm that no outcome is open at upgrade time, since it would get no verdict.

**Test 5: a renamed tool.** Releases after 0.17.0 disallow custom tool names that start with `ant__`. Suppose `ant__lookup` became `lookup` in a new agent version. The client and any coordinators must point to that version, and the client must answer calls under both names until existing sessions end.